**Which plans and operating systems let Claude control my screen from the Code tab in Claude Desktop?**

Screen control is part of computer use, which the Code tab offers on macOS and Windows. Pro, Max and Ultra plans have it available, while Team and Enterprise plans get it as a public beta. Mac users need macOS 14 or later. On either platform, the Claude Desktop app has to be running for computer use to work. Team and Enterprise carry extra conditions: Claude Desktop v18.33141.0 or later, plus an Owner turning the feature on for the organization, which some organizations can't do.